**Q: Where does the OAuth app's secret go on a Claude Managed Agents vault credential? Java, new to this SDK.**

It goes in the credential's refresh settings. The Anthropic Java SDK takes the OAuth client secret through a builder method named `clientSecretPostTokenEndpointAuth("...")` on `BetaManagedAgentsMcpOAuthRefreshParams`, the same builder that holds `clientId` and `tokenEndpoint`.

```java
var refresh = BetaManagedAgentsMcpOAuthRefreshParams.builder()
    .tokenEndpoint("https://slack.com/api/oauth.v2.access")
    .clientId("1234567890.0987654321")
    .scope("channels:read chat:write")
    .refreshToken("xoxe-1-...")
    .clientSecretPostTokenEndpointAuth("abc123...")
    .build();
```

Replace `"abc123..."` with your app's secret. The finished `refresh` object is passed to `.refresh(...)` on `BetaManagedAgentsMcpOAuthCreateParams.builder()`. That builder produces the `auth` of the MCP OAuth credential that you store in the vault with the beta method `client.beta().vaults().credentials().create(...)`.